An IT administrator at a sporting-goods distributor is writing a runbook for unblocking the Claude Console, which its returns-assistant team opens for Claude Models on Google Cloud (Anthropic managed). Google treats it as a third-party app. Her draft assumes the app is new, but a colleague saw it already listed.

The runbook needs three branches, all starting at **Security > Access and data control > API controls** in the Google Admin console, with the **Service Settings** privilege:

- **New app:** click **Manage App Access**, then **Configure new app**, search for client ID `713353885684-ipfv4m15r2hpjl35kb76napu1lghk3mc.apps.googleusercontent.com`, and click the result.
- **Already under Configured apps:** click **Manage App Access**, point to the app, and click **Change access**.
- **Requested by someone:** click **Apps pending review**, point to the app, and click **Configure access**.

After any branch, she makes the same **Scope** and **Access to Google data** choices.